**I can't find a "restore" or "recover" path in the Zoom Video SDK API. Does that mean there's no way to recover cloud recordings?**

Recovery exists, but the word doesn't appear in the path. The Zoom Video SDK API recovers cloud recordings with a PUT request on a `status` path, at either the session level or the single-recording level:

```
PUT /videosdk/sessions/{sessionId}/recordings/status
PUT /videosdk/sessions/{sessionId}/recordings/{recordingId}/status
```

The first recovers a session's recordings (operation ID `recordingStatusUpdate`). The second recovers a single recording (operation ID `recordingStatusUpdateOne`). Both belong to the Cloud Recording tag in the Video SDK inventory of the partner-built Zoom plugin for Claude.